Sending a message, submitting a batch, counting tokens, or calling the Models, Files, or Skills endpoints of the Claude API can all be limited to trusted networks, and so can opening the Claude Console. Switching from an API key to a Workload Identity Federation token doesn't avoid the restriction, since both credentials are covered. A Claude Platform organization gets this control from its IP allowlist, which is in beta.